**Worked example: from one debrief to a scheduled brief in Claude Cowork**

A recruiter hiring a Senior PM for Growth follows Claude Academy's interview debrief synthesis use case, an HR workflow in Claude Cowork that takes about 10 minutes. Its output is a debrief brief that lays out the panel's agreements, its disagreements and the points to resolve. It leaves the choice to hire or not with the panel.

**First run.** She drags three files into `Hiring / Senior-PM-Growth / debrief` on her machine: `scorecards-export-ARivera.csv`, `competency-rubric.pdf` and `interview-plan.docx`. She points Cowork at that folder and asks for the brief. Cowork reads the files and writes the brief into the same folder.

**Customizing.** After reviewing the draft, she has Cowork edit `/recruiting-pipeline`, a skill from the Human Resources plugin, with her feedback.

**Scheduling.** She wants future briefs waiting before each debrief starts, so she enters:

```
/schedule Weekdays at 9am. Check the hiring folder for candidates with all scorecards in, run /recruiting-pipeline on each, and write the brief to Hiring/<role>/debrief.
```

Opening Scheduled in the Cowork sidebar is the other way to set this up. Each weekday morning, Cowork looks through the hiring folder for candidates whose scorecards have all been submitted, runs the customized skill on each one and files the brief in that role's debrief folder.

**Sharing.** Her version of the skill now holds the team's rubric, its convergence threshold and the rule that the decision stays with humans. She shares it with the other recruiters and hiring managers, who then walk into debriefs with an identical brief and use the meeting for unresolved questions.